A recipe platform's editorial agent already works with a roster, a set of other agents it coordinates for tasks such as nutrition checks and copy edits. Now the company wants to re-tag hundreds of archived recipes in stages, and the developer assumes she must build a second agent so the existing helpers are not disturbed.

She can keep one agent. In Claude Managed Agents, dynamic workflows let an agent run many agents in phases as a background run, and they can be combined with a roster. On its own the setting is:

```
multiagent: {type: "multiagent_20261001", workflows: {type: "enabled"}}
```

Alongside subagents, the same object looks like this:

```
multiagent: {type: "multiagent_20261001", subagents: {...}, workflows: {type: "enabled"}}
```

Updating the agent with `POST /v1/agents/{id}` creates a new version. New sessions get the latest version unless they pin one, and an agent managed by `ant apply` is changed through its file instead.